A short line such as `bash: nonexistentcommand: command not found` costs tokens when an application sends it back to Claude, and so does a lengthy test log or the text of a big data file. Error messages, command outputs on stdout and stderr, and large file contents are the variable token costs of the bash tool in the Claude API. They sit alongside the fixed input tokens for the tool's definition, so a token estimate that counts only the definition comes out too low.